What will this command touch, and how can anyone tell that it worked? A new hire supporting a translation agency's project-tracking assistant wants both answers before rerunning initialization on the company's server, as a fix instructs.

The install is a Claude Enterprise MCP tunnel on Docker Compose, and the command runs its setup component. Setup writes two things to the `data/` directory: its certificate authority (CA) and the proxy's server certificate. If it finds a CA already in `data/`, it keeps that CA. The directory should therefore be left intact before the run.

Success shows in the log, which ends with this line:

```
init completed successfully
```

The new hire runs setup from the install's deployment directory on the first host. On an added host, setup can add a second CA to the tunnel and replace that host's certificate.